**Quality bar for scripts bundled in an Agent Skill**

*Best practices for the code in `scripts/`?*

The Agent Skills specification gives three guidelines for the executable code that a skill keeps in its optional `scripts/` directory, where agents can run it:

1. **Dependencies.** A script should either be self-contained or state clearly what it depends on.
2. **Errors.** It should include helpful error messages.
3. **Edge cases.** It should handle them gracefully.

Take a PDF skill with a script at `scripts/extract.py`. If that script relies on an outside package, document the package. If it is handed a path that doesn't exist, it should report the problem in a useful message, and an unusual input such as an empty file should be dealt with cleanly.